Some Claude models are open only to organizations that Anthropic has verified. Getting access means finding the verification program that matches the intended use case, for example the Cyber Verification Program, and applying to it. The models marked with this limited availability status include Claude Mythos 5, Claude Mythos 5.1 and Claude Mythos 5.2, and an unverified organization cannot use them.